A cardiology service director suspects that some patients diagnosed with heart failure were started on drugs or doses that fall short of current recommendations, but she has no estimate of how many. One figure comes from Anthropic's customer story on Qualified Health and the University of Texas System.

According to that story, in the first month of deployment at the University of Texas Medical Branch (UTMB), Qualified Health's platform, built with Claude Sonnet 4.5, revealed that as many as a third of patients with heart failure had opportunities for improved optimization in guideline-directed medical therapy, meaning treatment whose medications and dosages align with the latest guidelines. The platform produced the finding by integrating notes, laboratory results, imaging and procedural records and applying guideline-based criteria. The figure is an upper bound ("as many as") from one month at UTMB.